The founder of a subscription coffee business wants to see what ordered instructions for signing up a buyer look like on the page. Anthropic's "The Complete Guide to Building Skills for Claude" illustrates its sequential workflow orchestration pattern with a sample onboarding workflow. Each numbered markdown step names an example MCP tool, meaning a tool from a connected service:

```
## Workflow: Onboard New Customer

### Step 1: Create Account
Call MCP tool: `create_customer`
Parameters: name, email, company

### Step 2: Setup Payment
Call MCP tool: `setup_payment_method`
Wait for: payment method verification

### Step 3: Create Subscription
Call MCP tool: `create_subscription`
Parameters: plan_id, customer_id (from Step 1)

### Step 4: Send Welcome Email
Call MCP tool: `send_email`
Template: welcome_email_template
```

Step 2 waits for payment method verification, and Step 3 takes its customer ID from Step 1, which shows a dependency between steps. The welcome email comes last.